Choosing where inference happens, which is what data residency calls for, is done in the agent's model settings in the Claude Managed Agents beta. Two conditions come with it: a per-session override is possible, and roster uniformity applies, which matters for multiagent setups that have a roster. The field that pins the location is `model.inference_geo` on the agent.